"It forbids two things, so everything else should work," reasons a contractor building a crossword-hint bot. He has attached a single policy to the bot's role on Claude Platform on AWS: the lockdown intended for Zero Data Retention (ZDR) workspaces, which denies `aws-external-anthropic:CreateBatchInference` and `aws-external-anthropic:CreateFile`. The bot cannot fetch even one hint. A Deny-only AWS IAM policy grants no permissions, so nothing allows `CreateInference`, the action behind synchronous calls to `POST /v1/messages`. The remedy is a second policy that allows something. One option is the managed policy `AnthropicInferenceAccess`. Another is a single-workspace Allow listing `CreateInference`, `CountTokens`, `GetModel`, `ListModels` and `GetWorkspace` on the workspace ARN. That narrower policy assumes AWS SigV4 authentication; a principal using an API key also needs `aws-external-anthropic:CallWithBearerToken` allowed on `Resource: "*"`.